A developer running a recipe-planning API has finished the Azure side of bringing his own encryption key and now can't find where to register it in the Claude Console.

On Claude Platform, an Azure Key Vault customer-managed encryption key (CMEK) is added under **Encryption keys** on the Data retention page, at https://platform.claude.com/data-controls/retention#encryption-keys. When that area is missing, he selects **Organization** from the dropdown menu at the top of the page. He needs to be an Organization Admin, with CMEK turned on for the organization.

Registration and use are separate stages. He first adds the key and verifies it, then selects a workspace from the same dropdown and attaches the key there. Attaching can't be undone.

If he prefers code to clicking, adding and attaching the key on Claude Platform can be scripted with the Admin API instead of the Console.